# Worked example: a Claude apps gateway on AKS serving Microsoft Foundry

A platform team runs its Claude apps gateway on AKS and owns a Microsoft Foundry resource named `example-foundry`. They want developers' model requests to go there without storing a key.

**The upstream.** In `gateway.yaml`, they add an entry with the `foundry` provider:

```yaml
upstreams:
  - provider: foundry
    resource: example-foundry
    auth: { use_azure_ad: true }
```

No URL is needed, because the gateway derives the endpoint from `resource`, giving `https://example-foundry.services.ai.azure.com`. A team on a sovereign cloud such as Azure Government would set the optional `base_url` to override it.

**The identity.** `use_azure_ad: true` is the preferred authentication and resolves through `DefaultAzureCredential`. To supply it with an identity on AKS, the team federates a User-Assigned Managed Identity with the cluster's OIDC issuer and binds it to the gateway's service account. The gateway then picks it up via `WorkloadIdentityCredential`. Had they hosted on ACI or App Service, enabling a system-assigned or user-assigned managed identity on that resource would have done the job. They passed over an API key, which works but is project-wide and doesn't rotate automatically.

**The role.** They grant the gateway's identity `Foundry User` on the Microsoft Foundry resource. `Cognitive Services User` is the other accepted role.

**The model names.** Microsoft Foundry identifies models by deployment names that an admin chooses, and these are not canonical model IDs. The team's last step is a top-level `models:` block that maps each canonical ID to the matching deployment name.